A real-estate listings site wants Claude for a buyer chat, a mortgage-calculator function that the chat can call, and an overnight job that rewrites listing descriptions. The developer's checklist of open questions is long.

Much of it is answered by the `claude-api` skill, an open-source Agent Skill bundled with Claude Code. For the Messages API it gives Claude SDK documentation in the project's language: installation, quick start, common patterns and error handling. The calculator draws on its tool use guidance, which includes the beta tool runner where available. The chat draws on streaming patterns for chat UIs, and the overnight job on offline batch processing at 50 percent cost.

Prompt caching guidance covers prefix-stability design, breakpoint placement and a silent-invalidator audit. The skill also holds current model IDs, context window sizes, pricing and common pitfalls. Typing `/claude-api` followed by the question invokes it.